Every morning Grace, a support operations manager, reruns the same Claude Code prompt so her team's status board shows today's numbers. The board is an artifact, a live web page that Claude Code publishes to claude.ai, and it currently holds a snapshot from the session that built it. An artifact can instead call MCP connectors, the connected tools on a claude.ai account, each time someone views it, so the page shows current data.

Connector calls from artifacts are available on Pro, Max, Ultra, Team, and Enterprise plans and require Claude Code v2.1.209 or later. On earlier versions, Claude publishes the page with whatever data the session gathered while building it. By default, calls use the viewer's account and connectors, so two teammates can see different data on the same board.